**Q: Our company is on Claude Enterprise. Is there a place to see the skills that everybody here can use, and who puts them there?**

Yes. Open the Skills directory in Claude (Customize > Skills, then the "+" button, then "Browse skills") and look at the "Your organization" tab. On Team and Enterprise plans, that tab lists the skills available to your entire organization.

The tab includes skills that organization owners have provisioned centrally, and it also includes skills that your colleagues have published to the organization. A skill that one colleague shares directly with you is handled differently: it doesn't appear in the directory and goes straight to your skills list.